Developers leaving Claude Sonnet 4.6 need to know which thinking mode applies when they configure nothing on the new model. Anthropic's migration notes answer that adaptive thinking is on by default, so it is active from the start with no step to enable it. The model with this default behavior is Claude Sonnet 5, identified as `claude-sonnet-5`.